Claude Code projects, in which Claude coordinates related tasks as parallel threads, are available with a Claude account in three places: claude.ai/code, the desktop app, and the Claude mobile app. They aren't available in the terminal CLI, the VS Code extension, or the JetBrains plugin. The feature is in public beta on Pro, Max, Ultra, Team, and Enterprise plans.